Before choosing a model for a tabletop campaign helper, a solo developer lists her requirements. Campaign notes are long and cached, and if a request is refused she wants to resend it to another model without buying the cache again.

Fallback credit on Claude Platform covers that need: a refusal carries a credit token, and the retry on the fallback model redeems it. The feature is in beta, under the header `fallback-credit-2026-07-01`, and it supports these models:

- Fable: `claude-fable-5-2`, `claude-fable-5-1`, `claude-fable-5`
- Mythos: `claude-mythos-5-2`, `claude-mythos-5-1`
- Opus: `claude-opus-5-6`, `claude-opus-5-5`, `claude-opus-5`
- Sonnet: `claude-sonnet-5-6`, `claude-sonnet-5-5`

She picks `claude-sonnet-5-6` from the list and sends the beta on every request that might be refused, because a refusal has a token only when its request had the beta.